**Q: I work with sandboxed agents a lot. What isolation does Claude's computer use run in, and how should I roll it out on my machine?**

There is no sandbox. Computer use, in beta for Pro, Max, and Ultra plans in Claude Cowork and Claude Code on Claude Desktop, has Claude interacting directly with your desktop, apps, and browser. The safeguards include per-app permissions, an app blocklist, and a system that scans for signs of prompt injection, and you can stop Claude at any point. None is perfect: Claude makes mistakes and attacks keep evolving. Anthropic recommends starting with apps you trust and simple tasks such as research or organizing, writing specific, carefully tailored prompts so Claude doesn't do things you didn't intend, and monitoring its work, especially early on.